The Superhuman Mail listing in the Claude marketplace gives sample requests to type in Claude. To summarize emails, it suggests "every morning, summarize all tech newsletters I received this week". For drafting in the user's voice and tone, the example is "draft an email introducing myself to the new team". For preparing for the day, it offers "what do I need to prepare for tomorrow's meetings?"